**Setting up two token files for one back end**

Leaving a federation rule's audience blank usually means that federation and client authentication expect different audiences. A back end built on the Linked billing beta then needs two JWTs from its identity provider, one per audience, each in a file. The client assertion, sent to `auth.claude.com`, belongs in the file that `CLIENT_ASSERTION_FILE` names. The federation JWT, which the SDK and CLI read, belongs in the file that `ANTHROPIC_IDENTITY_TOKEN_FILE` names.